**Text that screen readers call a "graphic", and related text rules**

A screen reader announces slide text as a "graphic" when its shape is missing `txBox="1"`. In `pptxgenjs` that happens on an `addText` call with no `placeholder` unless `isTextBox: true` is set, an option that causes no visual change. Lining text up with a shape, line or icon at the same x takes `margin: 0`, because of the box's internal padding. Notes for the speaker stay out of on-slide text boxes and go in once per slide as plain text. Anthropic's `pptx` skill in the anthropics/skills repository gives these rules, with this call for notes:

```js
slide.addNotes("...");
```